**Q: I'm a paralegal who just started using the IP Counsel plugin from Anthropic's claude-for-legal repo. I assumed the portfolio tracker only handles trademarks and patents. Is that so?**

No, it covers five kinds of asset. In the register template of the `/ip-legal:portfolio` skill, an asset's `type` is trademark, patent, copyright, design or domain. The trademark entry lists these `status` values: pending, registered, lapsed, abandoned and cancelled.

Asset entries also record the jurisdiction, the mark or title, the record owner (the registered entity name), application and registration numbers, and key dates such as filing and priority dates. Three fields tie the asset to people and systems: `docket_id` is the ID in the IP management system, `outside_counsel` names the firm, and `business_owner` gives an email or team. A `notes` field is included as well.